`resultType` is the result discriminator used in SEP-2663, the Model Context Protocol (MCP) Tasks Extension proposal created 2026-04-27 and preserved in Final status as a historical record. In its example flow, the value `"task"` appears once, on the `CreateTaskResult` that the server returns for the original `tools/call`. All `tasks/get` responses use `"complete"`, including those for an unfinished task. An excerpt of one such response:

```json
{
  "resultType": "complete",
  "taskId": "786512e2-9e0d-44bd-8f29-789f320fe840",
  "status": "input_required"
}
```

The task's progress is reported in `status`, which can read `"working"` or `"input_required"` next to `"resultType": "complete"`.